To track Zoom Meeting SDK usage from webhooks, a server listens for four events: `meeting.started`, `meeting.ended`, `meeting.participant_joined` and `meeting.participant_left`. Each one is passed to its own handler by a switch on the request's `event` field, and the server answers with status 200 afterwards. The partner-built Zoom plugin (anthropics/knowledge-work-plugins) shows this in its "Minutes Calculation for Billing" guide as an Express route, `POST /meeting-webhook`, using `express.json()`.

```javascript
app.post('/meeting-webhook', express.json(), (req, res) => {
  const { event, payload } = req.body;
  
  switch (event) {
    case 'meeting.started':
      handleMeetingStarted(payload);
      break;
    case 'meeting.ended':
      handleMeetingEnded(payload);
      break;
    case 'meeting.participant_joined':
      handleMeetingParticipantJoined(payload);
      break;
    case 'meeting.participant_left':
      handleMeetingParticipantLeft(payload);
      break;
  }
  
  res.status(200).send();
});
```